When patterns conflict, an agent that generates code, tests or documentation is told to follow the most recent or explicit one. Faced with complex requirements, it breaks them into smaller pieces, and when it lacks sufficient context it asks the user for clarification. All three instructions come from the edge cases of Pattern 2, the generation agent template in `system-prompt-design.md`, which belongs to the agent-development skill of Anthropic's plugin-dev toolkit for Claude Code.